**Decision guide: does Claude's label blocking cover this route?**

Sensitivity label blocking (beta, Claude Enterprise plans) stops Claude from working with content that has chosen Microsoft Purview labels. Coverage has gaps, so it shouldn't replace your organization's own access controls. Ask four questions about any route content might take.

**Who is connecting?** Blocking follows the Microsoft Entra tenant you connected. Someone who connects with an account from a different tenant, or with a personal Microsoft account, isn't subject to your blocked labels. Sharing a file with that person doesn't change this.

**Did the content arrive outside the Microsoft 365 connector?** A file attached in chat, a project, or Cowork isn't checked, and local files in Cowork aren't either. The same goes for text someone pastes, types, or quotes, such as lines lifted from a blocked document, or a blocked email quoted in an unlabeled forward, reply, or draft.

**Whose label is being read?** For a document, only its own label counts. Content that is linked or embedded inside it gets no separate check. New files and emails that Claude creates aren't checked.

**Is a self-installed tool involved?** Local MCP servers and desktop extensions that people add on their own in Claude Desktop sit outside label blocking. To stop them for people signed in to your organization:

- Go to Organization settings > Plugins > Connectors (beta).
- Turn off "Allow local MCP servers."
- Choose "Block all desktop extensions."

A policy on the computer can override both settings.